An estimator should go into the next order already aware of what the customer requested last time and was refused, because the same request, longer payment terms for instance, will come back. For that reason, declined concessions are written into the change record of a revised quote along with the items that did change. The instruction to Claude comes from `revisions.md` in the Claude for Manufacturing plugin's `quote-build` skill.